**What TypeScript callers see for an invalid `skills` entry (Claude Agent SDK)**

Give `query()` a skill entry that can't be an exact name, and the TypeScript Claude Agent SDK tells you which rule was violated. The `skills` option is the list of Agent Skills that Claude may invoke. With `skills: ["docs:*"]`, for instance, the wildcard suffix produces the text below. This behavior dates from version 0.3.221, since earlier releases skipped the check. The SDK reports the problem by throwing an `Error`.

```text
Invalid skill name "docs:*": wildcard-suffix names are not allowed; list each skill by its exact name.
```